**Launching Sonnet 4.6 with room for a whole project**

Owen is a graduate student on the Pro plan who analyzes a large simulation codebase with Claude Code. He is used to Sonnet 4.6, has usage credits on his account, and wants a session that can take in much more code than its standard window allows.

Sonnet 4.6 reaches a 1 million token context window only through its `[1m]` variant. On Pro, Max, and Ultra plans, the way to get it is to name that variant with the `--model` flag when starting Claude Code:

```bash
claude --model 'claude-sonnet-4-6[1m]'
```

Sonnet 4.6 with 1M context isn't included in any subscription, so on Pro, and likewise on Max and Ultra, it requires usage credits. The tokens Owen uses in that session are billed to his credits.